The MCP server is the component in a Model Context Protocol (MCP) flow that actually contacts the external service. Take a GitHub MCP server: when it receives a CallToolRequest from the MCP client, it makes the request to GitHub to fetch the user's repositories. GitHub responds with the repository data, and the MCP server wraps that data in a CallToolResult and sends it back to the MCP client.